**Limits of the SSE stream for Claude Managed Agents sessions**

The server-sent events (SSE) stream of a Claude Managed Agents session, opened with `client.beta.sessions.events.stream` in the Python SDK, places demands on the client. Your process has to stay alive for the entire turn, and it cannot pause and then resume across a gap. The connection is also exposed to network trouble. A blip at the wrong moment can drop you mid-stream, and there is no clean way to recover from the point where you left off.